A hostile Slack message can carry instructions that the agent may follow, so what the sandbox can reach should be kept small. Secrets do not belong in it, and any repo or MCP credentials that get added should grant only what such a message ought to be able to touch. Outbound traffic can be narrowed too: the claude-quickstarts guide for the Slack Managed Agents bridge suggests considering `limited` networking with an allowlist, a change made in `environments/slack-assistant.yaml`.